The `Couldn't open Claude Desktop` message in Claude Code has changed wording twice. Before v2.1.285, it ended with `Open Claude Desktop and run /desktop again.` Before v2.1.275, the whole message was `Failed to open Claude Desktop. Please try opening it manually.`, and it didn't say what failed. From v2.1.285, the ending reads `Open Claude Desktop and try again.`